Behavioral evals for a shopping or merchant agent are needed at different moments, and no single set of cases or deciding signal serves them all. A merge, a change to one flow, a model being chosen or upgraded, and live production each call for their own set to run and their own way of reading the result. This four-occasion table is the run pattern of commerce-evals, a skill in the commerce-builder plugin for Claude Code, published in anthropics/commerce-agents on GitHub.